Search Strategy, Source Management and Knowledge Synthesis are the three skills that power the search experience in Enterprise Search, a plugin in Anthropic's knowledge-work-plugins repository. Search Strategy covers query decomposition and source-specific translation. Source Management keeps track of which MCP sources, meaning connected company tools, are available. Knowledge Synthesis combines results from multiple sources into coherent answers.